"Long context prompting for Claude 2.1" is an article that Anthropic published on December 6, 2023. It reported that Claude 2.1 recalled information very well across its 200,000-token context window, the span of text the model can take in at once. The article also reported a weakness: the model could be reluctant to answer a question based on a single sentence in a document, especially when that sentence had been injected or was out of place. According to Anthropic, a minor edit to the prompt removed this reluctance.